A ferry company's timetable assistant has run on Claude Fable 5.1 for months. Its engineer is drafting an upgrade test plan and wants to know which request rules she has to learn again.

On the Messages API, many baseline rules for Claude Fable 5.2 and Claude Mythos 5.2 match Claude Fable 5.1. Adaptive thinking stays always on, and effort still defaults to `high`. Prefilling the assistant message still returns a 400 error, as does forcing a tool call. `temperature`, `top_p`, and `top_k` are still left out. Structured outputs remain unavailable in organizations with customer-managed encryption keys (CMEK), and 30-day data retention is still required.

```python
model = "claude-fable-5-1"  # Before
model = "claude-fable-5-2"  # After
```

Testing remains necessary, because some things did change. For example, Claude Fable 5.1 can't read thinking blocks produced by Claude Fable 5.2.